**Detecting refusals and failed turns with async tools**

To notice that a turn failed or the model refused, a Claude Managed Agents (beta) client needs three signals once async tools let the agent continue during tool calls. One is an event type, `session.error`. Another is the field such clients already check, `stop_reason` (`stopReason` in Java and PHP, `StopReason` in C# and Go). The third, read on idle events, is `stop_details` (`stopDetails` in Java and PHP, `StopDetails` in C# and Go).